**A laptop left on the train**

A field surveyor reports that he left his laptop on a commuter train, still signed in to Claude. He is also signed in on his desktop and in a browser at a shared workstation, and he can't remember where else.

An organization owner in Claude for Government can close all of them at once. On the **Users** page, the **…** menu on the surveyor's card has **Sign out everywhere**. It ends every session he has open, in the browser and in Claude apps on all his devices. It does not block the account: he can sign in again from his desktop and carry on working. Only a deactivated account is unable to sign back in.